Up to 80% less time reviewing code, and up to 90% less development time on specific coding tasks: these are two results that Anthropic's customer story credits to Claude Code, a command-line coding tool. The company that achieved them was Classmethod, a cloud integrator based in Japan that uses the tool for AI-driven development.